Tiny serial numbers fill a table in the asset register that Priya's team automates for a regional hospital's equipment store. In a picture of the whole screen, the digits are too small to tell a 3 from an 8, and she wonders whether cropping alone would help.

The `zoom` tool of the computer toolset, described in the Claude API beta Messages reference, does more than crop. It takes a screenshot of a rectangular region, and the crop is then scaled up to fill the image budget so that fine details become legible.

The rectangle is given in `region` as four numbers, (x0, y0, x1, y1), in the coordinate space of the full screenshot. For the serial-number column, the input might be:

```json
{ "region": [200, 150, 420, 500] }
```

The result is that narrow column enlarged to use the available image budget.